Piped output could supply the request IDs for spend limit and RBAC (role-based access control) requests in the Anthropic CLI (`ant`) starting on 2026-11-02. From that date the CLI also had generally available methods, described as GA, for RBAC, spend limits and analytics. The release responsible for both changes was version 2.5.0.